**Q: With Granola connected, does Brand Voice only care about full transcripts? I figured the notes would be redundant.**

The notes matter too. The discover-brand skill in the Brand Voice plugin, built by Tribe AI for Claude Cowork, describes Granola as an AI notepad for meetings that captures both meeting notes and transcripts, and it treats both as valuable. Its reason for reading the notes is that they often contain summarized brand decisions and action items. A brand discovery run should therefore draw on the notes as well as the transcripts instead of skipping one of them.